**`cache_control` breakpoints and forward-only invalidation (Claude Messages API)**

`cache_control` breakpoints divide a Claude prompt into cached segments, and invalidation travels through those segments in one direction only. When the content at a breakpoint changes, that segment is invalidated along with every segment positioned after it. Segments positioned before the change remain valid and can still be reused. In a prompt ordered as tools, instructions, documents and conversation, a rewrite of the instructions invalidates three segments and spares the tools. On Claude models with preserved thinking, editing earlier content can also produce a 400 error if the request sends thinking blocks back.